# Questions and answers for teams evaluating Claude Code on GitLab

**What is Claude Code for GitLab CI/CD?**
It is an integration that carries out Claude Code's AI tasks in isolated GitLab CI/CD jobs. The output returns to the project as commits delivered through merge requests (MRs).

**Is it generally available?**
It is in beta at present. Expect that features and functionality may evolve.

**Who maintains it, and where do we get help?**
GitLab is the maintainer. For support, use issue 573776 in gitlab-org/gitlab, at https://gitlab.com/gitlab-org/gitlab/-/issues/573776.

**What do developers gain?**
A developer describes what is needed, and Claude proposes a complete MR containing both the changes and an explanation. Issues can become working code through one command or mention.

**Will the code fit our conventions?**
Claude is project-aware. It follows the guidelines in the project's `CLAUDE.md` file and the patterns found in the existing code.

**Where does it run, and under which controls?**
The jobs use your own GitLab runners, with your branch protection and your approvals. This is what makes the integration secure by default.

**Do we have to use the Claude API?**
No. There are three providers, offered so that teams can meet data residency and procurement needs. The Claude API is the SaaS option. Amazon Bedrock brings IAM-based access and cross-region options. Google Cloud's Agent Platform is GCP-native and uses Workload Identity Federation.

**Does the region matter?**
Regional endpoints reduce latency. They also help meet data-sovereignty requirements while you continue under existing cloud agreements.